An unfilled `[PLACEHOLDER]` marker in the ip-legal practice profile halts a freedom-to-operate triage before it gets going. The profile lives at `~/.claude/plugins/config/claude-for-legal/ip-legal/CLAUDE.md`, and reading it is step one of the fto-triage skill in Anthropic's claude-for-legal repository. When Claude finds the marker there, the skill's instruction is to stop and point the user to the setup command:

```
/ip-legal:cold-start-interview
```